Marta is a backend developer three hours into a database migration with Claude Code. The conversation has grown long, and she has started pasting her progress into a notes file because she expects the session to stop once it runs out of room.

She doesn't need the notes file for that purpose. Claude Code compacts the conversation automatically as it approaches the auto-compact window, the fill level at which the automatic pass runs, so a long conversation doesn't end the session. Compaction replaces the conversation with a structured summary, and most startup content, such as the project-root CLAUDE.md and auto memory, reloads. The automatic pass behaves exactly like typing `/compact` herself. Marta can keep working on the migration and let Claude Code summarize the history when the context window fills.